Suppose a team runs agents on its own Claude Managed Agents server and wants three things: a daily review of what those agents did, a warning when behavior is high risk, and a way to halt a risky agent automatically. All three come from one feature of self-hosted Claude Managed Agents, called risk detection, in which Claude itself does the reviewing of sessions.